**Cheapest way to run a computer use loop on Sonnet 4.6 or Opus 4.6**

*To cut output tokens in my desktop agent, I plan to turn thinking off completely. That has to be the minimum, doesn't it?*

On Claude Sonnet 4.6 and Claude Opus 4.6 with the `computer_20251124` tool, it isn't. Anthropic's internal benchmarking suggests that setting `effort` to `low` uses fewer output tokens than disabling thinking entirely. The reason is retries: at `low`, these models make fewer mistakes, so the loop spends less on repeating steps.

That makes `low` a strong option for a cost-sensitive loop on either model. The general default suggested for them remains `medium`, which has the best accuracy-to-cost ratio. Both models use computer use only through `computer_20251124`, a tool version that requires a beta header.